**`clientId` in `bootstrapOidc`**

`clientId` is a required string attribute of the `bootstrapOidc` object in Claude Desktop (since 1.10628.0). It is the OAuth client ID of the desktop app registration at the organization's identity provider, and that registration is a public client using PKCE. The object as a whole configures the browser sign-in whose token goes to the bootstrap server, the HTTPS endpoint serving per-user configuration. In an MDM profile, the entire object is written as one JSON string.

```json
{"clientId":"<client-id>","issuer":"https://idp.example.com","scopes":"<scopes>"}
```